A city council's IT technician, Ruth, is building a bot to sit in on weekly committee calls. Her program has already sent its token to Zoom, and she is unsure at what moment it should ask to enter the call.

In the quick start of the meeting-sdk/linux skill (partner-built Zoom plugin, GitHub repository anthropics/knowledge-work-plugins), a Zoom Meeting SDK for Linux bot joins inside the `onAuthenticationReturn` callback, and only when the result is `AUTHRET_SUCCESS`:

```cpp
void onAuthenticationReturn(AuthResult ret) {
    if (ret == AUTHRET_SUCCESS) {
        JoinParam join_param;
        join_param.userType = SDK_UT_WITHOUT_LOGIN;

        auto& params = join_param.param.withoutloginuserJoin;
        params.meetingNumber = 1234567890;
        params.userName = "Bot";
        params.psw = "password";
        params.isVideoOff = true;
        params.isAudioOff = false;

        meeting_service->Join(join_param);
    }
}
```

The check keeps the join request from going out before authentication succeeds. Ruth sets the user type to `SDK_UT_WITHOUT_LOGIN`, replaces the sample meeting number, name and password with her own, and passes the structure to `meeting_service->Join(join_param)`.